**Update RBAC Group (Claude API, beta)**

Update RBAC Group is the beta Claude API endpoint that changes the name of an RBAC Group in a Claude Enterprise tenant. It uses the POST method, with the group's ID in the path:

```
POST /v1/organizations/rbac_groups/{rbac_group_id}
```

One class of group is excluded. A group provisioned by an identity provider, marked with source type `"scim"`, cannot be modified via the API.